**Q: We're comparing a device against medical therapy, so there's no realistic way to hide the treatment. How does Anthropic's clinical-trial-protocol skill deal with a design like ours?**

Your trial would be open-label, and the skill in the anthropics/healthcare repository tells Claude to justify that design in protocol Section 6.4, "Measures to Minimize Bias: Randomization and Blinding". One listed justification matches your case: blinding is not feasible, with device vs medical therapy as the example. The other two are an objective endpoint that is not susceptible to bias and regulatory precedent for the indication. The skill also asks for bias mitigation through blinded outcome assessment and blinded data analysis. Its draft remains preliminary and does not substitute for FDA Pre-Submission meetings.